Two things decide how Claude approaches a plugin customization: whether `~~` placeholders (unfilled template values) remain in the plugin, and what the user asked for. Remaining placeholders lead by default to generic plugin setup, except when the user explicitly asks to customize one particular part. With none present, a narrow request like "customize the connectors" or "update the standup skill" leads to scoped customization, and a wish for broad changes leads to general customization. Anthropic's cowork-plugin-customizer skill, in the cowork-plugin-management plugin, defines these three modes.